A financial controller reviewing a draft deal analysis notices that it shows one earnings-per-share figure and says nothing about how the price paid is assigned to the acquired company's assets. She doubts that it reflects the accounting figure her company will report.

Two notes in the merger-model skill, from the investment-banking plugin in Anthropic's anthropics/financial-services repository, address both gaps. The skill tells Claude: "Always show both GAAP and adjusted (cash) EPS where relevant". GAAP EPS follows generally accepted accounting principles. The skill also tells Claude to include purchase price allocation, the assignment of the price to what was acquired, and gives the reason: goodwill and intangible amortization matter for GAAP EPS. The skill's pro forma EPS table accordingly carries a line for intangible amortization (after tax), and its inputs include the acquirer's EPS on both a GAAP and an adjusted basis.